# Recipe: a "searches made" panel for a dinner-planning chat

**Problem.** A Swift dining app lets Claude search the web and also call a restaurant tool on the device. You want a side panel listing every search in the conversation. The app uses Claude for Foundation Models, the beta package for Apple's Foundation Models framework on the OS 27 betas.

**Setup.** The two kinds of tool are attached in different places.

```swift
let model = ClaudeLanguageModel(
  name: .sonnet5,
  auth: auth,
  serverTools: [.webSearch(maxUses: 5)]
)
let session = LanguageModelSession(model: model, tools: [FindRestaurantsTool()])
```

`FindRestaurantsTool` conforms to Apple's `Tool` protocol and needs no Claude-specific changes; when Claude asks for it, the framework executes it on the device. Web search is a server tool and cannot be set on the session, because `LanguageModelSession` is Apple's type. A second chat that needs a different server-tool set would get another `ClaudeLanguageModel`.

**Solution.** Read the conversation-wide list from the transcript.

```swift
for activity in session.transcript.claudeServerToolActivities {
  if case .webSearch(let search) = activity.content {
    print(search.query)
  }
}
```

**Discussion.** Each element is a `ClaudeServerToolActivity`, which stands for one server tool call. Its `content` describes the call: for a web search, that means the `query` and, after they arrive, the search results.

The package has a second way to obtain activities, the `claudeServerToolActivity(for:)` method on a `Transcript.Response` entry, which looks at one segment of one response. It is the weaker choice for this panel. When the model calls a client-side tool such as `FindRestaurantsTool` in the same turn as a search, the search result can show up in a later response. The per-segment method then reports the call without an `outcome`, and `claudeServerToolActivities` alone joins that call to its result.